**Asserting on a promise's outcome when testing a Claude Code mod**

When the thing being checked in a Claude Code mod test is a promise, the interesting part is what it settles with. To test that with the `claude-code/testing` kit, pass the promise to `expect`, put `await` at the start of the line, and insert one modifier directly after the closing parenthesis. For a promise that should succeed, that modifier is `.resolves`; for one that should fail, it is `.rejects`.

```typescript
await expect(promise).resolves.toBe('ok')
await expect(otherPromise).rejects.toThrow()
```